A developer building a code-migration assistant wants a side panel that shows the strategic guidance her agent gets from a second model. The panel only ever receives `[{"type": "redacted"}]`, yet the agent clearly acts on the guidance.

Her agent runs on Claude Managed Agents (beta) with an advisor, a model that the session's primary thread consults mid-turn. The advisor model's policy decides whether a client can read the advice, and it mirrors the result variants of the Messages API advisor tool. Models that return plaintext there deliver readable text content. Models that return redacted results deliver `[{"type": "redacted"}]` as the message content on every client surface, while the agent reads the full advice server-side.

Claude Opus 5.6 is a redacted advisor. For readable advice she needs a plaintext advisor such as `claude-opus-4-8`, which is valid only when the agent's own model is `claude-opus-4-8` or below.